Two freelance translators share an office. One lives in the US and pays for Claude's Max plan himself, and the other has a Pro subscription but is based abroad. Both have read about Anthropic's new proactive agent app and ask which of them can get in.

Claude Duet, announced as a research preview on October 21, 2026, is for individual accounts on the Pro, Max, and Ultra plans. Both translators hold one of those plans, but a plan alone does not open the app, because access is by waitlist. According to Anthropic's changelog, that waitlist starts with US Pro, Max, and Ultra subscribers. The translator in the US is therefore in the group that access begins with and would go through the waitlist. His colleague abroad is outside that starting group.